A platform engineer named Hana keeps a shared spreadsheet where colleagues are supposed to note each edit to the team's agents and their sessions. Half the edits never get written down, and the rows don't say whether the agent or one of its sessions changed.

The activity feed of the Claude Compliance API separates those two cases. On `GET /v1/compliance/activities`, `platform_agent_updated` means that an agent was updated on the API platform, and it carries `agent_id`, such as "agent_01HX...". `platform_agent_session_updated` means that an agent session was updated on the API platform, and it carries `session_id`, such as "session_01HX...". Hana requests both types together:

```
GET /v1/compliance/activities?activity_types[]=platform_agent_updated&activity_types[]=platform_agent_session_updated
```

Her script branches on each record's `type`, then reads `agent_id` or `session_id` accordingly.